# Worked example: a tool call counter for the Claude Code spinner

This example is a Claude Code mod, a plugin whose code registers event handlers called hooks. Claude Code runs each hook when its event occurs. The mod counts Claude's tool calls and shows the total beside the spinner. It needs three files:

```text
first-mod/
├── .claude-plugin/
│   └── plugin.json
└── hooks/
    ├── hooks.json
    └── register.js
```

`plugin.json` is the manifest, and `hooks.json` points to the code file. `register.js` is the hooks module, the JavaScript that tells Claude Code which events should trigger your functions:

```javascript
let calls = 0

export function register(on) {
  on('tool.call', async ($, e, next) => {
    calls += 1
    $.ui.invalidate('ui.render')
    return next(e)
  })

  on('ui.render', { component: 'Spinner' }, async ($, e, next) => {
    return next({ ...e, props: { ...e.props, suffix: ' · tool calls: ' + calls + '…' } })
  })
}
```

When the mod loads, Claude Code calls `register` once, and both hooks are registered. Now ask Claude to list the files and read the README. Just before the first tool runs, the `tool.call` hook raises `calls` to 1, requests a redraw with `$.ui.invalidate('ui.render')`, and lets the tool proceed through `return next(e)`.

The `ui.render` hook fires each time the spinner is drawn. Because `calls` is declared at the top of the file, this hook sees the value that the other one wrote. It keeps Claude Code's own spinner and adds the suffix after its word, so after three tool calls the line reads `Thinking · tool calls: 3…`.

To confirm that a terminal session loaded the mod, run `/plugin` at the prompt. The dim line beneath the tabs gives the count and names: `1 mod active · first-mod`.